A problem-first skill, as Anthropic's "The Complete Guide to Building Skills for Claude" defines it, begins from a need the user states, such as "I need to set up a project workspace". The skill then orchestrates the right MCP calls (calls to the tools of connected services) in the right sequence. The guide summarizes the division of work this way: "Users describe outcomes; the skill handles the tools." Its counterpart in the guide is the tool-first skill.